# Case study: a macOS recipe app that uses the Claude API

A small studio builds a cooking app for macOS. Users chat about recipes, and the studio also wants a short description written for every dish in its large catalog.

**Trying the idea.** Before writing code, the developer opens the playground in the Claude Console at `platform.claude.com/playground` and tests the API from a browser.

**The chat feature.** A cook asks a question and waits for the answer, which is a conversational interaction. Those requests go to the Messages API at `POST /v1/messages`.

**The catalog descriptions.** Nobody is waiting on these, and there are a great many of them. The Message Batches API at `POST /v1/messages/batches` processes large volumes of Messages requests asynchronously and reduces the cost by 50 percent, so the studio sends this job there.

**The house style guide.** Many calls rely on the same file. The Files API exists for files used across multiple API calls, so the studio uploads the guide with `POST /v1/files`. The API also has a `GET /v1/files` endpoint.

**Authentication.** CLI sign-in is meant for a developer's own computer, and Workload Identity Federation is meant for CI or a server with an identity provider. The shipped app fits neither description. The Claude API has further methods, among them App Attest for an iOS or macOS app and a Developer API key, and the studio picks App Attest for the app. Had the studio reached Claude through a cloud platform, it would have used that platform's own credentials.